Multistep automation with the Claude API bash tool means that one user request becomes several tool calls, each run by your application in the same shell session. Take a request to install the requests library, create a Python script that fetches a joke from an API, and run it. In Anthropic's example, the calls arrive in this order:

1. `pip install requests`
2. A heredoc (inline file content) beginning `cat > fetch_joke.py << 'EOF'`, which writes the script
3. `python fetch_joke.py`

Step 3 can open `fetch_joke.py` because the session maintains state between commands.